**Q: We're drafting requirements for a model evaluation at an insurer. What criteria did DXC set before it chose Claude?**

DXC Technology fixed five criteria before picking a model for its insurance work, according to Anthropic's case study. The first was governance by default, with every action traceable. The second was production over pilots. Third came a focus on the core, on the grounds that 25% of an insurer's cost sits in underwriting and 75% in claims. The fourth was returns measurable decision by decision, and the fifth was speed to value. Claude cleared that bar in the evaluations and benchmarks that DXC ran to make the decision.